Thirty days is the default length of time before Claude Code removes a subagent's transcript, the `agent-{agentId}.jsonl` file saved for that subagent. The deletion is automatic cleanup and follows the retention sweep rules of Claude Code. If an old transcript is gone from a session's `subagents/` folder, the retention period to look at is the one named `cleanupPeriodDays`.